**Can a risky version hide behind a clean plugin record?**

*Our audit reads only the plugin list from the Claude Enterprise Plugins API, and I figured that covers whatever is uploaded.*

It can. On the plugin object, `reach` (how far the version extends) and `content_scan` (its scan result) describe only the served version, the one members get. A newer, unserved version isn't reflected there.

Compare `latest_version_id` with `served_version_id`. When they differ, list the versions with `GET /v1/organizations/plugins/{plugin_id}/versions` and apply your flagging tests to the unserved ones. For a flagged plugin, download the served version, and also fetch any unserved version that meets a test, putting the relevant version's ID in the path:

```
GET /v1/organizations/plugins/{plugin_id}/versions/{version}/content
```